A new hire on a marketing team opens Claude Desktop on a third-party platform (3P) and looks for the place to pick between a short conversation and a longer job. He can't find one and wonders whether something is missing.

Nothing is missing: Unified Claude is on. With this feature, he types straight into the message box on the home screen, with no choice to make first, and each message he sends from the home screen starts a task. A task is a conversation in the **Claude** tab where Claude has more tools than in a chat.

What the task can do depends on the machine. If his laptop doesn't have Claude's virtual machine, he still gets tasks, but they are tasks without shell commands.